**Q: How do I get each new bit of text as it streams, plus a running version, without keeping my own buffer? Same question for JSON. Anthropic SDK, TypeScript.**

`MessageStream`, returned by `anthropic.messages.stream()`, has an event for each. A delta is one incremental piece sent by the API, and the second parameter of each listener is a snapshot.

`.on('text', (textDelta: string, textSnapshot: string) => …)` fires when the API sends a text delta. `.on('inputJson', (partialJson: string, jsonSnapshot: unknown) => …)` fires when the API sends a JSON delta.

```ts
stream.on('text', (textDelta, textSnapshot) => {
  console.log(textDelta, textSnapshot);
});

stream.on('inputJson', (partialJson, jsonSnapshot) => {
  console.log(partialJson, jsonSnapshot);
});
```

Note the types: `textSnapshot` is a `string`, while `jsonSnapshot` is `unknown`, so TypeScript makes you narrow it before reading properties.